**What do I do with an `unknown` plugin scan result?**

*Odd one here. I uploaded through the Claude Plugins API and the `content_scan` finished, `completed`, but the result is `unknown`. It didn't say `fail`, so is it fine to leave?*

Don't leave it. Only `pass` and `warn` clear a plugin version, so `unknown` is handled as a blocking result unless you know content scanning is off. The step for a scan that is `completed` with `unknown` is to store a new version of the plugin. Then look at that version's scan. If it also reads `unknown` and you have nothing to change in the files, contact support. As with any scan, act on a different result if a later read shows one.